Before rolling out a new tool to her site reliability team, Ingrid wants a list of what it covers. Her engineers write monitoring queries, watch servers and applications, dig through logs and handle incidents, and she needs to check which of these tasks are addressed.

The Dynatrace plugin for Claude Code includes Dynatrace observability skills, and its Claude marketplace listing names their scope:

- DQL query patterns
- application and infrastructure monitoring
- log analysis
- problem investigation
- incident response workflows

Ingrid can match each item to her team's work: query writing falls under DQL query patterns, server and application watching under monitoring, log digging under log analysis, and incident handling under problem investigation and incident response workflows. The skills come with the Dynatrace MCP server, which gives live platform access to the team's Dynatrace environment from Claude Code.